**Claude Approvals and entry to a GitHub merge queue**

Claude Approvals adds a check to GitHub pull requests that reports who has to approve them, but it doesn't decide when a pull request enters a merge queue. GitHub's own rule makes that decision, normally after the pull request's required checks pass. Entry can also happen while the **Claude Approvals** check is still running. If that check then doesn't pass, remove the pull request from the queue.